**Review comments: a Python cost forecaster for Claude Opus 5.5 with thinking**

This function forecasts two turns of Claude API spend with thinking, the reasoning Claude does before answering. It uses the Claude Opus 5.5 rates of $4 per million input tokens and $20 per million output tokens (USD).

```python
IN_RATE = 4 / 1_000_000
OUT_RATE = 20 / 1_000_000

def forecast(prompt, thinking, summary, answer, hidden):
    billed_thinking = 0 if hidden else thinking
    turn_1 = prompt * IN_RATE + (billed_thinking + answer) * OUT_RATE
    carried = (prompt + summary + answer) * IN_RATE
    return turn_1, carried
```

**Blocking: remove `hidden`.** The thinking `display` value has no effect on the bill. With a 2,000-token prompt ($0.008), 3,000 thinking tokens ($0.06) and a 500-token answer ($0.01), the first turn costs $0.078. Setting `hidden=True` erases the largest item.

**Blocking: `carried` uses the wrong length.** A thinking block that stays in the context is input at the size of the full thinking, not of its summary. On Claude Opus 5.5, all 3,000 tokens return on the next turn with the prompt and the answer: 5,500 tokens, or $0.022 at the input rate. For other models, check which blocks are kept, because stripped or dropped blocks aren't billed.

**Suggested: model the cache.** Prompt caching bills earlier turns, thinking included, at the cache read rate. Take that rate as an argument because it differs by model, and note that thinking settings must stay the same for the cache to keep matching.

**Suggested: add progress updates.** They count toward `output_tokens` at full length but not toward `thinking_tokens`, so they need their own term.